**The call that has not arrived yet**

A client expects three tool calls, sees two, and delays its replies until the third appears. The third may not come, since the server can withhold a call until the client has answered others. Replying to each call without waiting for more avoids the problem, and nothing prevents it: answers are accepted in whatever order they are ready and while the status is `running`. These rules belong to Claude Managed Agents sessions created with `async_tools={"type": "enabled"}`.